Ruby 3.0 is the minimum version needed for the Ruby language server plugin that Anthropic keeps in its claude-plugins-official GitHub repository, and later versions also meet the requirement. Versions of Ruby older than 3.0 fall short of it. The plugin with this requirement is ruby-lsp for Claude Code.